Clearance, enforcement, portfolio tracking and IP clauses in agreements are the kinds of work named for people who manage trademarks, copyrights, patents, trade secrets and open source obligations. A user who starts the setup and finds that this is not their area is sent to `/legal-builder-hub:related-skills-surfacer`. Both the description and the pointer appear in the preamble that opens the cold-start setup interview of the `ip-legal` plugin in anthropics/claude-for-legal.